**Reading up to the result versus reading everything**

A loop that should stop once Claude's `ResultMessage` has been received needs a different iterator from one that should see every message Claude sends. In the Python Agent SDK, `ClaudeSDKClient` offers `receive_response()` for the first need, with the `ResultMessage` as the final item it yields, and `receive_messages()` for the second. Avoid leaving either loop early with `break`, because that can cause asyncio cleanup issues.

```python
import asyncio
from claude_agent_sdk import ClaudeSDKClient


async def main():
    async with ClaudeSDKClient() as client:
        await client.query("Hello Claude")
        async for message in client.receive_response():
            print(message)  # ends after the ResultMessage


asyncio.run(main())
```